**Worked example: rewriting a release-notes prompt for Claude Sonnet 5.5**

A developer inherits this prompt and plans to run it on Claude Sonnet 5.5:

```text
Write release notes from these commits
```

**Step 1: find the relevant advice.** Anthropic's "Prompting best practices" is the prompt engineering reference for current Claude models, including Claude 4.6 and later models and Claude Haiku 4.5. It has three parts: model-specific guidance, general techniques (general principles, output and formatting, tool use, thinking, agentic systems, and capability-specific tips), and migration considerations for prompts written for earlier generations.

**Step 2: scan the model's guide.** Claude Sonnet 5.5 differs from Claude Sonnet 5 in effort calibration, initiative and scope, running without up-front thinking, JSON output on reasoning tasks, user-facing progress updates, tool use in chat, mid-turn user messages, verification on coding tasks, tool-call handling, complex visual inputs, and safeguard refusals. The developer reads initiative and scope closely.

**Step 3: make the request explicit.** Current Claude models respond well to clear, explicit instructions. The rewrite specifies the format and constraints, and it numbers the steps because their order and completeness matter.

**Step 4: ask for the extras.** The developer wants upgrade tips, which the task does not strictly require, so the prompt requests them by name. The same principle makes "Create an analytics dashboard" weaker than a version that adds "Include as many relevant features and interactions as possible. Go beyond the basics to create a fully-featured implementation."

```text
Write release notes from these commits, in Markdown, under 300 words.
1. Group the commits into Features, Fixes and Removals.
2. Summarize each commit in one sentence.
3. Check that every commit appears once.
4. Go beyond the summary and add upgrade tips for each removal.
```